`onLiveTranscriptionStatus` is called when the status of live transcription (Zoom's automatic speech-to-text) changes. In the Zoom plugin's Windows Meeting SDK captions example, it switches on an `SDKLiveTranscriptionStatus` argument with four cases and prints a line for each: stopped, started, user subscribed and connecting.

```cpp
switch (status) {
    case SDK_LiveTranscription_Status_Stop:
        std::cout << "Live transcription: STOPPED" << std::endl;
        break;
    case SDK_LiveTranscription_Status_Start:
        std::cout << "Live transcription: STARTED" << std::endl;
        break;
    case SDK_LiveTranscription_Status_User_Sub:
        std::cout << "Live transcription: USER SUBSCRIBED" << std::endl;
        break;
    case SDK_LiveTranscription_Status_Connecting:
        std::cout << "Live transcription: CONNECTING" << std::endl;
        break;
}
```